`thinking: {type: "enabled", budget_tokens: N}` is the Claude API's thinking form for older models. Opus 4.6+, Sonnet 4.6+, and Fable and Mythos 5/5.1/5.2 use `thinking: {type: "adaptive"}` instead. On three models the older form fails outright: Claude Opus 5.6, Claude Sonnet 5.6 and Claude Opus 5.5 answer `budget_tokens` with a 400 error. A Python SDK request to one of them uses the adaptive form.

```python
with client.messages.stream(
    model="claude-opus-5-6",
    max_tokens=64000,
    thinking={"type": "adaptive"},
    messages=[{"role": "user", "content": "Check this proof"}]
) as stream:
    for text in stream.text_stream:
        print(text, end="", flush=True)
```